The claude.com article "Manage costs and demonstrate ROI for Claude Code on Google Cloud" links usage measurement to stakeholder reporting. According to the article, an organization first tracks actual use of Claude Code and correlates the metrics to the value it is getting from the tool. It can then deliver these to the stakeholders who need to analyze the return on investment (ROI) and business impact of using Claude Code.